**`compaction_incomplete_turn` and `compaction_nothing_to_summarize` in the Claude Messages API**

`compaction_incomplete_turn` and `compaction_nothing_to_summarize` are two HTTP 400 error codes of the Claude Messages API. The first is returned when a compaction request ends on an `assistant` turn that is not finished. The second is returned when `messages` holds no `user` or `assistant` content to summarize or adopt.

```
error_code: "compaction_incomplete_turn"
error_code: "compaction_nothing_to_summarize"
```